`requireCoworkFullVmSandbox` ("Require full VM sandbox") is a deprecated boolean key of Claude Desktop, with a default of false, present since version 1.2581.0. It is described as running tools inside an isolated virtual machine (VM) instead of the host, with stronger isolation, slower file access and no host-process tools. On third-party deployments Claude Desktop no longer reads the key and ignores any value set for it, so it should be removed from the configuration. It is not available in the Admin Console.